**First step for an agent that writes and runs Python**

A hobbyist is building an astronomy tool in which an agent writes scripts to predict satellite passes. The agent must be able to download libraries, but the rest of the internet should stay closed for now.

In Claude Managed Agents (beta, header `managed-agents-2026-04-01`), this calls for a cloud environment, the reusable definition of the agent's sandbox. The Python SDK creates one like this:

```python
environment = client.beta.environments.create(
    name="python-dev",
    config={
        "type": "cloud",
        "networking": {"type": "limited", "allow_package_managers": True},
    },
)

print(f"Environment ID: {environment.id}")
```

Choose a `name` that is unique and descriptive so that environments are easy to tell apart. The combination of `limited` networking and `allow_package_managers` opens the package registries and code hosts. If the tool later needs an orbital-data site, that host has to be added to `allowed_hosts` inside `networking`.